**A new hire finished a Claude Academy course on her own account before joining us. Can it count for our organization, and could it vanish later?**

Yes on both. The member can move the enrollment from her personal account to your organization. After the move it counts toward your organization, and the Admin API's `GET /v1/organizations/academy/enrollments` lists current members' enrollments that count that way. The move is also one of the moments that set the enrollment's `updated_at`.

An enrollment is deleted when the member deletes their Claude Academy data or their Claude account. If you keep your own copy of enrollments, allow for a record that you stored earlier no longer being listed.